**The fresh professional profile rule in commercial-legal setup**

"Fresh professional profile" is a rule in the cold-start-interview skill of Anthropic's commercial-legal plugin (claude-for-legal repository). It directs Claude to build the profile only from the user's typed answers and the documents they explicitly share. Personal Claude history, unrelated conversations, the home-directory CLAUDE.md, prior sessions and user memory are excluded. If something relevant surfaces in the current conversation, Claude is to ask before using it, and nothing personal goes into the team practice profile unless the user types or approves it.